**Copy error details in Claude for Outlook**

Copy error details, also available as a copy icon, sits next to an error in the Claude for Outlook chat pane. Select it and paste the result into a text editor to see what failed on a gateway or cloud provider connection. The `status` line gives the HTTP status. The `model` line gives the model ID that Outlook sent. The text under `Raw error` is what the gateway or cloud provider said. If you don't manage the connection, send this text to your IT team.